"How much will all this speed testing cost?" asks the manager of a podcast-summary service built on the Claude API. Nothing has been run yet, and the engineer intends to weigh many changes on the project's eval, its set of scored test tasks.

Pricing such a measured latency search happens in steps. Before any run, the engineer takes token counts from the logs or the code, reads the current Models Overview and Pricing documentation, and quotes a range that is labeled as an estimate. Once the baseline (the current setup) has run, its price comes from its measured cost per request. After that, the plan is re-priced from what each stage really cost. The quote also says which limit binds, dollars or minutes, so the manager knows whether money or time will end the testing first.